Coarse-grained location, in the context of product features on Anthropic's commercial products such as Claude for Work, means location at the city/region level. Claude may determine it from a team or organization member's IP address when that member uses a feature that benefits from location data. One example is using web search to ask Claude to find local results. This use is optional, and administrators or individual members can disable it in their settings.